CMEK, the customer-managed encryption keys feature of Claude Platform, doesn't guarantee coverage for every early-stage feature. A beta or research preview feature that Anthropic doesn't list in its CMEK coverage for Claude Platform might not be covered. Anthropic's list of features that CMEK turns off or changes is also not exhaustive, and an organization should review it with its team before setting up CMEK.